`limit`, `page`, `order_by` and `order` control paging and ranking in `GET /v1/organizations/analytics/user_cost_report`, the legacy Claude Enterprise per-user cost report. `limit` sets rows per page from 1 to 1000, with a default of 20. `page` takes the opaque cursor from the previous response's `next_page` field. `order_by` picks the ranking metric, either `amount` (the default) or `list_amount`, and `order` sets the direction, either `desc` (the default) or `asc`.

```http
GET /v1/organizations/analytics/user_cost_report?starting_at=2026-03-01T00:00:00Z&limit=100&order_by=list_amount&order=asc
```